**Does getting Enterprise Frontier Safeguards cover traffic from our end users, or just our own staff's usage?**

By default, Enterprise Frontier Safeguards (EFS), a beta offering that includes Claude Platform on AWS, is for your organization's internal use only. Extending it to your customers requires Anthropic to approve your company to offer EFS to them. With that approval, Access Transparency (the log of Anthropic personnel access to covered data) follows different rules, but solely in the organization that carries your customers' traffic. Your other organizations keep the ordinary behavior: on Claude Platform on AWS, Access Transparency turns on one workspace at a time, when you enable EFS or attach a customer-managed key, and can't be turned off afterward.